**Q: I run a clothing shop on Shopify. I assume the content-strategy skill in Anthropic's Small Business plugin only looks at sales totals per product and ignores things like sizes and colours. Is that so?**

No, it looks further than that. Alongside per-SKU revenue and units, the skill pulls three more things from Shopify. Variant performance shows which size, colour or option is actually moving. Inventory on hand keeps the sales brief from pushing a product that is about to stock out. Product images and descriptions flow straight into asset generation downstream, after the brief. For a clothing shop, the variant data is the part that reveals whether a particular size or colour accounts for a product's sales.